It is Friday at a podcast network, and the engineer won't install the link between claude.ai and the episode-archive MCP server until Tuesday. He wants the certificates generated for him, and the Owner is away next week.

For a Claude Enterprise MCP tunnel, the credential he needs is a setup token. With it, the stack's setup component adds the certificate authority (CA) through the tunnel certificate API, which is in beta. The Owner clicks **Create setup token** under **Setup tokens** and enters a name. The token expires after 1 day unless 7 days is selected under **Expires in**, so she selects 7 days. She copies the token right away, because it is shown once.

Whoever holds a setup token can add or revoke a CA on the tunnel. If the engineer used his own certificates, the Owner would skip this step.